Running on both the Claude API and two clouds, a travel-booking assistant retries refused requests on another model. Its developer wants to know which beta headers he may vary without losing the cache discount.

That discount is fallback credit, a Claude Platform beta in which a refusal returns a token that the retry redeems. Betas must match across the refused request and the retry, with these exemptions:

- **`server-side-fallback` and `fallback-credit` betas:** they can differ, although the retry must still carry one of them.
- **`fast-mode-2026-02-01`:** exempt on the Claude API. On Claude Models on Google Cloud (Google managed), the retry has to leave it out.
- **`thinking-binding-controls-2026-08-01`:** exempt everywhere except Claude Models on Google Cloud (Google managed) and Amazon Bedrock, where it must match.

His retry code should copy every other beta unchanged and apply these three rules per platform.